Dana holds the Owner role in her company's Claude organization, and developers have asked her to turn on automated pull request reviews. Their repositories sit at an address ending in `.ghe.com`, and she is unsure which setup instructions to use, since nobody at the company hosts a server.

The feature they want is Code Review for Claude Code, which posts findings as inline comments on GitHub pull requests. Their GitHub product is GitHub Enterprise Cloud with data residency, and Code Review supports it. To connect it, an Owner follows the GitHub Enterprise Server admin setup and enters the `ghe.com` hostname. This applies even though the data residency product is different from self-hosted GitHub Enterprise Server.

Code Review runs on Team and Enterprise plans only, and organizations with zero data retention enabled can't use it.